Which Claude model is cheapest for an agent that writes data-import scripts for accounting software? The developer ruled out the larger model because its tokens cost more. Per-token price lists do not predict the ranking, though. The unit to compare on the Claude API is cost per completed task, measured on the application's own traffic, since a model that fails still bills its tokens and then the retry.

The candidate list should include the larger model at reduced effort. On one coding subset in Anthropic's runs, a model with twice the token prices of the tier below it, run at `low` effort, matched that lower model at its default effort for about 7% more per solved task.

That figure is directional. To rank the candidates, run each model and effort combination on real import jobs and compare what each finished script cost.